**My public Claude projects went private after the Team upgrade**

We upgraded my account to the Claude Team plan, and projects I had marked public are now private. Is that a bug? How do my teammates get in?

That's expected after an in-place upgrade, the kind that turns your existing organization into the Team organization. Public projects in the account switch to private once the upgrade is complete. To open one up again, the project's owner goes to the project's Share menu and grants access to other people in the organization. If you own those projects, use the Share menu on each one that your teammates need.